An organization on a Claude Enterprise plan may want to know what a team is accomplishing with Claude, how much that usage costs, where people's sessions get stuck, and which recurring patterns could become shared skills. The feature that answers these questions is called smart reports. Its cost figures are stated at list price, and it becomes usable only after being enabled in the organization's settings.